**Stream or poll: two ways to learn an outcome's verdict**

A grader in Claude Managed Agents (beta) scores each iteration of an outcome, the rubric-defined task that a session works on, and records a `result`. A client can read that result in two places.

| | Event stream | Session object |
|---|---|---|
| What to read | `span.outcome_evaluation_end` events | the `outcome_evaluations` list |
| How | watch the stream | retrieve the session repeatedly |
| Example values | `result: "needs_revision"` | `outcome_id` `outc_01a...`, `result` `satisfied` |

Polling in the Python SDK takes one call and a loop:

```python
session = client.beta.sessions.retrieve(session.id)
for ev in session.outcome_evaluations:
    print(f"{ev.outcome_id}: {ev.result}")  # outc_01a...: satisfied
```

Whichever route is used, the meaning of the values is the same. `satisfied`, `max_iterations_reached`, `failed` and `interrupted` are terminal, so the outcome is over. `needs_revision` is different: the agent begins another iteration and the session carries on running.

That distinction matters most for stream readers, because seeing a verdict and knowing when to stop reading are separate questions. A drain loop that quits on any `span.outcome_evaluation_end` abandons the session midway whenever the grader asks for a revision. The loop should instead exit on the idle event, with exactly the condition that applies to sessions without outcomes, shown here in TypeScript form:

```ts
event.type === 'session.status_idle' && event.stop_reason?.type !== 'requires_action'
```

The second half of the condition keeps the loop alive when the session is idle only because it is waiting on the client.